**Memory endpoints (Claude API beta)**

Create a Memory, List Memories, Retrieve a Memory and Update a Memory are Claude API beta endpoints nested under a memory store. Creating uses `POST` and listing uses `GET` on the store's `/memories` path. For a single memory, identified by `{memory_id}`, retrieval uses `GET` and updating uses `POST`.

```
POST /v1/memory_stores/{memory_store_id}/memories
GET  /v1/memory_stores/{memory_store_id}/memories
GET  /v1/memory_stores/{memory_store_id}/memories/{memory_id}
POST /v1/memory_stores/{memory_store_id}/memories/{memory_id}
```